Each month, Reuben reports to leadership at a legal aid nonprofit on how Claude is going. His only figure has been the number of accounts created, which tells him little about whether people actually use it.

The Claude for nonprofits admin guide names three leading indicators for Acceleration, the third rollout phase, which covers scaling and integration. They are the percentage of weekly active users, the percentage of users with 10+ chats, and the project adoption percentage.

Reuben can replace his account count with these three percentages and monitor them as the rollout grows. For this phase, the guide recommends tracking activity metrics in the usage analytics dashboard and with surveys. Usage analytics can be viewed on Team and Enterprise plans, so his organization's plan determines whether that view is covered.